**TypeScript Agent SDK: can the sandbox block reading a directory?**

Yes, with `denyRead`. It is a `string[]` property of `SandboxFilesystemConfig`, the type of `sandbox.filesystem`, and it lists file path patterns that are denied read access in sandbox mode. The default is `[]`, so the list stays empty until you fill it.

```typescript
options: {
  sandbox: {
    enabled: true,
    filesystem: { denyRead: ["/srv/archive"] }
  }
}
```

Pass that `options` object to `query()`, replacing the example path with yours. Should part of the blocked directory need to stay readable, list it in `allowRead`, which re-opens paths inside a `denyRead` path, and put it in the same `sandbox` option.